Swapping Claude Opus 5.5 for Claude Fable 5.2 made a video-streaming company's bug-fixing agent worse, and the only setting carried over untouched was a 16,384-token limit on each turn's output. That limit, the output cap, can affect two models very differently.

On Anthropic's internal benchmark of about 130 repository tasks, run with a plain API agent loop, Claude Fable 5.2 at `high` effort solved 19.5% and 21.1% in two runs at 16,384 tokens. Claude Opus 5.5 at `medium` averaged 57.6% (58.2% and 57.0%) under the same cap. In both models' runs, a turn that reached the cap ended the attempt. The two models were scored by different versions of the benchmark's grading code. At 64,000 tokens, Claude Fable 5.2 solved 77.4% in a single run, so the company should raise the cap and retest before judging the newer model.